`--transform-error error.message -r` tells Anthropic's `ant` CLI to pull only the error message out of a failed Claude API request. Error shaping mirrors the success path, where `--transform` extracts fields from a response. A retrieval of a Claude Managed Agents (beta) agent with a bad ID shows the flag in use:

```sh
ant beta:agents retrieve --agent-id bogus --transform-error error.message -r
```

The method, URL and status of the failed request go to stderr. The message joins them there from `ant` 2.17.0, and earlier versions write it to stdout.